Four department heads at a retailer each ask the chief technology officer for their own AI agent, and he needs a reference point for how quickly a company can ship several specialized ones.

Rakuten offers one. According to Anthropic, Rakuten used Claude Managed Agents to ship specialist agents across product, sales, marketing, and finance, and each was live within about a week.

Claude Managed Agents is Anthropic's suite of composable APIs that pairs a tuned agent harness with production infrastructure. Users define the task, the tools, and the guardrails, while Anthropic runs the agent on its infrastructure and handles the agentic loop underneath. The about-a-week figure is what Anthropic reports for Rakuten's agents specifically.